Xata is a plugin listed in the Claude marketplace on claude.com. Its listing describes it as a way to "Manage Xata projects, Postgres branches, schemas, data, and platform resources through the Xata MCP server." That description names five things the plugin covers: projects in Xata, branches of Postgres, schemas, data, and platform resources. The work on all five passes through the Xata MCP server.